Streaming, in which a Claude API response is delivered incrementally as it is generated, should be used whenever an agentic request sets a large `max_tokens` (the cap on response length). Large means the 64,000 recommended for agentic work, or a higher value up to the model's maximum output, which is appropriate where a single cut-off attempt would be costly. A model-specific `max_tokens` recommendation in the Effort parameter documentation replaces the 64,000 when one exists.